The Delete a Telemetry Destination endpoint of the Claude API is `DELETE /v1/organizations/telemetry_destinations/{destination_id}`. It belongs to the beta organization endpoints. A telemetry destination is a place to which the API sends spans for a list of workspaces, and one call to this endpoint deletes both the destination and that workspace list. The deletion is permanent, so the destination cannot be brought back afterward.